Per-command allowed domains are the hosts that a shell command carries with it, and they change how Claude Code's auto mode treats that command. In auto mode, a classifier model reviews actions instead of you, and a matching allow rule normally resolves an action immediately. A shell command with per-command allowed domains is an exception: it routes to the classifier even when an allow rule matches. The reason is that a rule approves the command, not its hosts.